**How do I pull my organization's Claude API costs from the command line? I just want a curl call I can paste.**

The legacy Get Cost Report endpoint, `GET /v1/organizations/cost_report`, returns your organization's Claude API costs in USD, aggregated into daily buckets. This call works with curl:

```bash
curl -G https://api.anthropic.com/v1/organizations/cost_report \
    -H 'anthropic-version: 2026-10-21' \
    -H "Authorization: Bearer $ANTHROPIC_API_KEY" \
    -d 'starting_at=2024-10-30T23:58:27.427722Z'
```

Swap in your own `starting_at` timestamp. One caution before you build on it: this endpoint belongs to the legacy Usage and Cost API. If you are writing a new integration, use `GET /v1/organizations/analytics/cost` in the Usage and Cost Analytics API instead.